Late in a month-end close, a controller pastes a long hexadecimal string beginning with 0x into his chat with Claude and types only, "What is this?" He wonders whether he needed a special command.

With the TRES Finance plugin for Claude Code, he should not need one. Its `tres-tx-story` skill is meant to trigger when a user pastes a transaction hash, meaning a long hex string starting with 0x, and asks anything about it. It is also meant to trigger when a user supplies a hash and asks to "analyze", "explain", "visualize", "diagram", "show me what happened in" or "tell the story of" a transaction. The skill instructs Claude: "Always use this skill for transaction hash analysis — do not attempt to answer from memory alone." It has Claude fetch the transaction from TRES Finance instead.